**Which `action` and value should my code assume for a placeholder? The Compliance API's Security posture endpoint shows `attested_completed`, and no activity ever reached our SIEM.**

Read it as an `attested` activity with the value `completed`, timed at the entry's `attested_at`. An attestation shown with its activity missing is row 10 of the daily check's decision table, and that table treats the row 10 placeholder as an `attested` activity whose value pairs with its `status`, if any value does. `attested_completed` pairs with `completed`; `attested_accepted_risk` and `failed_check_accepted_risk` pair with `accepted_risk`.

Build the placeholder from the response entry and mark it as having no activity. After that, update its `status` and `state` on each run that shows the attestation.